**New to this. The Claude API call that removes a service account from a workspace wants an "org:admin" token. Where does one come from?**

There are two ways to get the OAuth access token with the `org:admin` scope that the Remove Workspace From Service Account endpoint requires. The first is to log in from the command line and request that scope:

```bash
ant auth login --scope org:admin
```

The second is a workload identity federation (WIF) rule. A token from either route satisfies `DELETE /v1/organizations/service_accounts/{service_account_id}/workspaces/{workspace_id}`. An Admin API key is not a substitute, because this endpoint does not accept Admin API keys.